In a desktop tutoring app written in Java, a spinner appears while Claude's streamed answer is pending, and the completion callback hides it. When a student presses Stop before any text has come back, the spinner keeps turning, so the developer added a separate cleanup path.

Version 3.19.0 of the Anthropic Java SDK, released on 2026-12-09, covered this case. From that release, a handler's `onComplete` is also called when the `AsyncStreamResponse`, the SDK's asynchronous stream, is closed before its response arrives. The cleanup can live in `onComplete` alone.

The release made a second change. Canceling the future of `onCompleteFuture()` now closes the `AsyncStreamResponse` or the `AutoPagerAsync`, the asynchronous pager. Before 3.19.0, the stream or pager ran on to its end after such a cancellation.